**Q: We're testing an already-marketed product for a use it isn't approved for. My reading is that it still counts as the study intervention under the NIH/FDA protocol template in Anthropic's Clinical Trial Protocol skill. Am I right?**

You are. Section 6 of the template, "Study Intervention," includes a product with a marketing authorization in three situations. The first is when it is used or assembled (formulated or packaged) in a way different from the approved form. The second is when it is used for an unapproved indication, which is your case. The third is when it is used to gain further information about an approved use. Describe your product under the subheadings of Section 6.